**A welcome message that never shows up**

An app sends a welcome note to a new user at `privaterelay.appleid.com`, and the user doesn't see it. That domain, like `private.icloud.com`, marks an Apple relay address, which an app's messages might not reach. Asking the person for a contact address is the recommended step. Such addresses can turn up in signing in with Claude (beta) because the account's own address is what fills the `email` claim.